Fundraise Up for Donors, a Claude marketplace plugin for giving to nonprofits on the Fundraise Up platform, carries a warning on its listing: "Only use plugins from developers you trust." The reason given is that Anthropic does not control which tools developers make available. Anthropic also cannot verify that those tools will work as intended or that they won't change.